To link @Claude, the agent that responds when tagged in a connected chat surface, to an external service in an authenticated way, an admin has two approaches described in the claude-tag-troubleshoot plugin's `config-guide` skill. One relies on OAuth and the provider's consent flow, with Google Workspace as the example. The other attaches an MCP server to sessions. The skill's name for an authenticated link of either kind is a connection, and it labels the two types OAuth-based connections and MCP connections.